A developer on a docs team wrote a Claude Code skill that names its own model, and she wants to know whether that choice also applies to helper agents and summaries during the session. She also has a prompt hook and would rather write a short model name than a full ID.

Claude Code 2.1.330 settled both. When Claude runs a skill that has a `model` setting, subagents, forks, compaction and `/recap` stay on the session's model. The exception is `context: fork` skills, which this change doesn't cover.

For her hook, 2.1.330 changed prompt hooks to accept model aliases such as `haiku` or `sonnet` in their `model` field:

```json
"model": "haiku"
```